Knowing when a group was made and when it last changed requires reading two values from the Claude API's Get Compliance Group endpoint, `GET /v1/compliance/groups/{group_id}`. They are RFC 3339 date-time strings, such as `2025-03-12T18:22:41.123456Z`, and either one may come back null, so check before parsing. The creation time is in `created_at`, while the most recent update time is in `updated_at`.